**Threat model: unintended Okta service apps obtaining Claude API tokens**

**Asset.** A federated Anthropic access token, issued through Workload Identity Federation (WIF) when an Okta JWT satisfies the `match` block of a federation rule.

**Actor.** Any team in the organization that can register a service app on the same Okta authorization server.

**Threat 1: a sibling app matches the rule.** Service apps on one authorization server share one issuer, so the issuer says nothing about which app is calling. If the rule omits `subject_prefix`, all of those apps match, and a newly registered one could obtain a token.
*Mitigation:* set `subject_prefix` to the intended app's full Client ID, with no trailing `*`. Okta puts the Client ID in the `sub` claim for `client_credentials` tokens.

**Threat 2: a token meant for another audience is presented.**
*Mitigation:* set `audience` to the value configured on the authorization server. Anthropic then rejects tokens issued for a different audience.

Both pins together look like this:

```json
"match": {
  "subject_prefix": "0oa1b2c3d4e5f6g7h8i9",
  "audience": "https://api.anthropic.com"
}
```

**Threat 3: the Client ID and audience are too coarse for the use case.**
*Mitigation:* add claims in the **Claims** tab of the Okta authorization server, then match them with the rule's `claims` map or a `condition` written in Common Expression Language (CEL).

**Threat 4: a rule is widened to admit more apps.**
*Mitigation:* give every service app a federation rule of its own instead of sharing one, and keep each `match` block at the narrowest scope that fits.